**Q: Steps the Brand Voice plugin follows when writing on-brand content?**

Five of them. The enforcement workflow in the brand-voice-enforcement skill, part of Tribe AI's Brand Voice plugin for Claude Cowork, runs in this order:

1. Analyze the content request.
2. Apply voice constants, the brand personality that stays the same across all content.
3. Flex tone for context, adapting it to content type and audience.
4. Generate content.
5. Validate and explain.

Analysis comes before any writing, voice is applied before tone is adjusted, and the workflow ends with validation and an explanation of the brand decisions.